A developer following a fix run of the Claude Security plugin for Claude Code sees the rendering step stop with an error that names a field. He wants a list of structural mistakes to check.

The script `patch_artifacts.py` validates `patches.json`, the working record with one unit per finding, and exits with code 1 on a bad record. Besides its rules on claims and on `confirmed`, it refuses:

- a malformed unit id or an unknown status;
- an `attempts` value that is missing on a written or declined unit, is not a whole number, or is 0 on a written unit;
- an attack path with an unknown kind or no text;
- a declined unit with no reason;
- a required `F<n>.diff` that is missing or holds no `diff --git` section;
- a unit id that `--prepare` did not lay out in `findings/`.

The message names the offending field.